A biotech founder is preparing for an investor meeting and worries that someone across the table will name a rival drug she has never heard of. She wants a list that leaves nothing important out.

The asset-comps skill in Anthropic's anthropics/life-sciences GitHub repository starts with this job. Phase 1, called Enumeration, has one objective: find all potential competitors for the subject asset, meaning the drug being analyzed. The skill tells Claude to be exhaustive, on the principle that "it's better to include too many than to miss a key competitor."

The phase runs under either of two conditions. One is that `progress.json` doesn't exist. The other is that this test is true:

```
current_phase == "enumeration"
```

The founder's first run has no `progress.json` yet, so it begins with Enumeration.